**Zero token counts on a Ruby tool runner message**

A message from the Anthropic Ruby SDK's beta tool runner that shows 0 for both top-level `usage.input_tokens` and `usage.output_tokens`, with `stop_reason: :compaction`, still had a cost. That cost appears in `usage.iterations`. To read the conversation summary it carries, look at `message.content.first.content`. These values identify the compaction response, which follows a call to `#compact_before_next_turn` with the `compact-2026-09-04` beta enabled.

```ruby
if message.stop_reason == :compaction
  summary = message.content.first.content
  cost = message.usage.iterations
end
```